Diego, a data engineer, switched off Claude Code's prompt for dangerous deletes in a scratch container, then moved the session into plan mode to sketch a cleanup and was surprised to be asked about an `rm` on his working directory.

That is expected. `CLAUDE_CODE_EVEN_MORE_DANGEROUSLY_SKIP_PERMISSIONS=1`, available from Claude Code v2.1.311, lets removals go unprompted only while the session is in `bypassPermissions` mode itself. Plan mode is excluded. The exemption is also limited to what the critical-path check flags in two tools, Bash and Monitor.

One part of that scope is wider than Diego might assume: commands that Claude Code can't fully parse count among the flagged ones, so they too run with no prompt. Since a command like `rm -rf ~` can go through unasked, he should keep the variable in isolated environments whose contents he can afford to lose.